Before starting a course project, a computer science student named Aiko begins planning a database to hold the chatbot's documents. She assumes that a bot that reads and edits files needs storage set up first.

For the MCP chatbot project in the Claude Academy course "Claude with Google Cloud's Vertex AI", she can drop that plan. All documents in the project are stored in memory for simplicity. The collection includes files like `document.pdf`, `spreadsheet.xlsx`, `report.txt` and `spec.md`.

The project's MCP server, the component that provides tools to Claude, reads and updates those in-memory documents through two tools: one that reads a document's contents and one that updates them. Aiko's setup work consists of adding her Anthropic API key to the `.env` file and installing dependencies with UV (recommended) or pip.